A graduate student in ecology has a folder of field measurements in mixed file formats, plus a database that a labmate built in DuckDB. He works in Claude Code and wants help opening the files, asking questions of the database, and recalling what he tried in last week's session. The DuckDB Skills plugin for Claude Code, made by the DuckDB Foundation, matches each need. According to its listing in the Claude plugin marketplace, it offers skills in five areas. It can read any data file, which covers his folder. It can attach and query DuckDB databases, which covers the labmate's work. It can search past session logs, which addresses last week's attempts. The listing also names searching the DuckDB/DuckLake documentation and installing or updating DuckDB extensions, which he could use when he needs a reference or an add-on.